**New to this. What are the big steps for getting a Google Cloud service authenticated to the Claude API through federation?**

Workload Identity Federation (WIF) from Google Cloud to the Claude API has three parts:

1. Register Google's issuer, `https://accounts.google.com`, with Anthropic as a federation issuer.
2. Bind your Google service account to an Anthropic service account. A federation rule does this by matching claims in the Google token and naming the Anthropic service account as its target.
3. Have the running workload fetch its Google-signed identity token and exchange it at `POST /v1/oauth/token` for a short-lived Claude API access token.

Two kinds of service account are involved: the Google one is attached to your workload, and the Anthropic one lives in your Anthropic organization. The workload calls the Claude API using the access token from step three.